**Claude Tag routines and daylight saving time**

A Claude Tag routine, a recurring job Claude runs for a Slack channel, fires at a fixed UTC time. Each daylight saving change therefore shifts its local time by an hour, in the same direction the clocks move. A routine running at 9am Pacific moves to 10am after the clocks go forward. One running at 9am Pacific before the clocks go back moves to 8am afterward. To correct the drift, ask Claude to reschedule the routine to the local time you want.